`STREAM_STATE_UPDATE` (8) and `SESSION_STATE_UPDATE` (9) are Zoom RTMS message types that the server sends when the stream state or the session state has changed. The same enum, `RTMS_MESSAGE_TYPE`, also lets the client ask. `SESSION_STATE_REQ` (10) requests session state and is answered by `SESSION_STATE_RESP` (11). `STREAM_STATE_REQ` (19) requests stream state and is answered by `STREAM_STATE_RESP` (20). The values appear in the RTMS data-types reference of the partner-built Zoom plugin for Claude.